**A reply that stalls and ends after five minutes**

Niko's team uses Claude Code through Microsoft Foundry. A streamed reply stops producing anything, and he asks whether his provider has any protection against a stuck stream.

It does. Claude Code's event-level watchdog runs on every provider, Foundry included. It aborts the stream when no response events parse, and its default timeout is 300 seconds. Niko doesn't have to turn anything on.

The watchdog tracks parsed events, not raw data. There is one exception: where the separate byte-level watchdog runs on a connection other than Amazon Bedrock, arriving bytes such as keep-alive pings also reset it for a limited time. The byte-level watchdog doesn't run on Foundry, so that exception doesn't apply to Niko.

`CLAUDE_STREAM_IDLE_TIMEOUT_MS` changes the timeout, and Claude Code raises values below 5 minutes to 5 minutes.